**Q: In the OpenShell quickstart's test session, curl to `api.anthropic.com/v1/models` came back 403 while example.com failed to connect at all. My reading is that the host is permitted but that path isn't. Correct?**

Correct. The NVIDIA OpenShell quickstart for Claude Managed Agents has the agent run five commands to confirm that the sandbox policy in `policy.yaml` holds, and three are supposed to fail:

- Writes to `/workspace` and to `/tmp` succeed.
- A write to `/etc` gives `Permission denied`.
- `curl https://example.com` gives `curl: (7) Failed to connect`.
- `curl https://api.anthropic.com/v1/models` returns a 403 body with `"error":"policy_denied"`, because the host is allowed and the route is not.

These failures are the expected results, so the policy should not be loosened to make them go away.